Every morning a support team lead asks for the previous day's Zoom meetings, and the analyst who loads them by hand would like to stop. The usage reporting guide in the Zoom plugin for Claude automates the load with the `node-cron` scheduling package:

```javascript
const cron = require('node-cron');

cron.schedule('0 1 * * *', async () => {
  // Run at 1 AM daily
  const yesterday = new Date(Date.now() - 24 * 60 * 60 * 1000);
  const from = yesterday.toISOString().split('T')[0];
  const to = from;

  await exportToDataWarehouse(from, to);
  console.log(`Exported data for ${from}`);
});
```

The expression `'0 1 * * *'` fires at 1 AM daily. The job subtracts 24 hours from the current time and keeps the date part through `toISOString().split('T')[0]`. That date serves as both `from` and `to`, so each run covers one day. `exportToDataWarehouse` is the guide's function that inserts meeting records into a BigQuery table.